How can an application send fewer cache re-warm requests to the Claude API while its users are idle? With the default prompt cache, a `max_tokens: 0` warm-up must be repeated at least every 5 minutes when no real requests come in. Giving the entry a longer life reduces that frequency. The option for it is the 1-hour time to live, `ttl: "1h"`, which suits bursty traffic separated by long gaps. Continuous traffic needs no scheduled re-warming.